Omar, who manages vendor agreements for a software firm, saved a copy of the rules for the central Model Context Protocol (MCP) server catalog when his team began using it. He assumes that the saved copy binds the firm for good.

The Official MCP Registry Terms of Service can change. The operators of the official MCP Registry, which is currently in preview, may modify all or part of the terms, for example to reflect changes in the law or in the Model Context Protocol. Notice of modifications is posted to the website or a successor location, so that is where Omar should look.

Continued access to or use of the Registry counts as acceptance of the modified terms. If the firm disagrees with a new version, it should stop accessing and using the Registry.